A prompt cache read costs a percentage of the base input price, and that percentage depends on the Claude model.

| Share of base input price | Models |
| :---- | :---- |
| 2.5% | Claude Fable 5.2, Claude Mythos 5.2, Claude Fable 5.1, Claude Mythos 5.1 |
| 5% | Claude Opus 5.6, Claude Opus 5.5, Claude Sonnet 5.6, Claude Sonnet 5.5 |
| 10% | The general rate |

On Claude Sonnet 5.5, for instance, 5% of the $2 input price gives $0.10 per million tokens.